Nobody can be enrolled in a sequence without a Common Room contact ID, so enrollment begins by checking that the contact is saved. The check matters for targets found through web search or through Common Room's Prospector. For those, the compose-outreach skill in the partner-built Common Room plugin instructs Claude to offer to save the person before going further, and the tool it names for that is `commonroom_create_object`.